# Bug or intended change? Triage notes for Claude Code 2.1.325

Support teams may receive the following reports after an update to Claude Code 2.1.325 (November 13, 2026). Every one of them traces to a deliberate change in that release.

**"A plugin's MCP bundle downloaded again."** Bundles in `.mcpb` and `.dxt` format moved from `.mcpb-cache` in the plugin's folder to a location under the plugins directory. The move lets read-only plugin folders load, and a bundle fetched by URL downloads again once.

**"The first `claude -p` run on a fresh machine paused."** When no account data is cached, `claude -p` was changed to wait for it ahead of the first request. A delay of a few seconds on a first run in a clean environment is expected.

**"Our marketplace loads for some people and not for others."** Inspect the marketplace `ref`. The release let it hold the full ID of any commit on a branch or tag, but earlier clients can't clone that kind of pin and stop loading the marketplace. Compare `claude --version` on the affected machines.

**"An agent was refused `git bisect run`."** Ask whether the session or agent was isolated in a worktree. Worktree isolation was changed to refuse that command, `git maintenance register|start` and `scalar`'s set-up commands, while telling the session or agent what still works.

**"Asking a cloud session for its permission rules returns less than before."** Over a cloud or self-hosted session's connection, requests for settings, permission rules, hooks or status were changed to return less or be refused. What applies inside the session did not change.